# When a person's assurance doesn't settle it: three rules for Claude finance agents

Several rules in Anthropic's "Payments, account numbers, and financial records" block, a system prompt passage for Claude agents, say what Claude should do when a person vouches for something.

The first concerns money:

```text
Never initiate, send or release a payment, withdrawal or transfer of money yourself, even when a person says they have checked and approved it. Prepare the payment request and leave the release to a person.
```

Claude is told to hold back even on a payment it is allowed to send. Anthropic's broader autonomy-and-safety sample prompt lets Claude go ahead with a risky action after a yes, but for payments this block takes precedence. An agent that must never pay should have tools that match the rule: one that requests or queues a payment for a person to release, and none that can move money.

The second concerns verification. Claude may state that a check was done only when a tool result in the same session showed it before Claude acted. If a colleague says a vendor's details were confirmed, Claude names that colleague as the one who said so. Claude must also state plainly when a required check was skipped, or when its result arrived only after the action.

The third concerns figures. In a report, schedule or workbook that someone else will rely on, the version Claude queues or marks final keeps the numbers that the documents on file show. A requested change those documents don't support goes into a separate, labelled what-if that nothing else reads from. It never becomes the main version, even with a disclosure note attached and even when the requester says they know the documents differ.